If a token validator pinned to the `.com` host sits behind a US Gov deployment of the Claude Office add-in, it rejects every request, and an AWS OIDC identity provider in the chain has the same problem. Tokens from that sovereign cloud carry an `iss` on a different host, and their JWKS signing keys are published there too. Admin consent likewise goes through the sovereign authority, at `https://login.microsoftonline.us/<tenant-id>/adminconsent?client_id=<app-id>`. The claude-for-msft-365-install plugin therefore directs backends to validate against `login.microsoftonline.us`.